**Watching more files after one file changes**

Sometimes a change to one file reveals other files that Claude Code should monitor, and their names weren't known when the hook was configured. A FileChanged hook handles this by returning the absolute paths in an array named `watchPaths`. Two rules govern the result. First, the returned array takes the place of the whole dynamic watch list, so a dynamic path that should stay watched has to appear in it again. Second, whatever the `matcher` configuration names stays under watch no matter what the array contains.